**Design note: a job that syncs Claude Tag settings from a repository**

*Goal.* Make Slack channels match a configuration kept in version control, using the Claude Tag API (beta, Claude Enterprise organizations only), which changes how Claude behaves in Slack.

*Keys.* The configuration identifies channels by Slack's own IDs. The job finds each channel by those IDs and sets up any channel that is missing. In the Python SDK, with the Enterprise Admin API key in `ANTHROPIC_API_KEY`:

```python
client = anthropic.Anthropic()

page = client.beta.organization.claude_tag.slack_channels.list(
    slack_workspace_id="T01ABCD2EFG",
    slack_channel_id="C05HJKL6MNP",
)
```

*Comparison.* The job compares each returned channel's stored values with the configuration.

*Writes.* Settings that differ are sent. Settings that the configuration doesn't declare are cleared with `null` (`None` in Python).

*Exception 1, reply mode.* This setting controls how Claude takes part in a channel, and it can't be cleared. The job omits it from the request unless the configuration declares one.

*Exception 2, restricted runner pool.* This is an environment that only some members may use, chosen by an organization owner in claude.ai. If the API refuses the environment with `runner_pool_restricted`, the job resends the other settings and reports the difference to an owner. The resend is needed because a request with one rejected setting stores none of them.

*Drift between runs.* We ask an organization owner to turn on Claude Tag read-only mode. It stops most manual changes and doesn't block API requests, so the job can still write.